To decide which pods may call Claude, the developer of an aquarium's exhibit-sign writer on Amazon EKS needs the exact text by which a pod's token names its owner.

With Workload Identity Federation (WIF), the Claude API accepts a projected service-account token, a JSON Web Token (JWT) signed by the cluster's OIDC issuer. A federation rule matches its claims. The `sub` claim follows the Kubernetes convention `system:serviceaccount:<namespace>:<service-account-name>`, so service account `inference-worker` in namespace `inference` produces:

```json
{
  "iss": "https://oidc.eks.us-west-2.amazonaws.com/id/6FA42E7BFDE8549CB...",
  "sub": "system:serviceaccount:inference:inference-worker",
  "aud": ["https://api.anthropic.com"],
  "kubernetes.io": {
    "namespace": "inference",
    "serviceaccount": { "name": "inference-worker", "uid": "..." }
  },
  "exp": 1775524120,
  "iat": 1775523520,
  "jti": "..."
}
```

The namespace comes before the account name in `sub`. The `aud` claim is an array, and the `kubernetes.io` object repeats the namespace and gives the service account's `name` and `uid`. The rule's `subject_prefix` takes the `sub` value.